**The "What's new in Claude Code" session at Code w/ Claude 2026 San Francisco**

Code w/ Claude 2026 San Francisco was Anthropic's developer conference. Its program included keynotes, demos and conversations with the teams behind Claude, and among its sessions was one titled "What's new in Claude Code."

That session took place on May 6, 2026, in San Francisco, USA, with a scheduled time of 10:30AM to 11:00AM. Dickson Tsai of Anthropic was the speaker. Anthropic's listing described the talk as "A twenty-minute summary of what's new in Claude Code: what shipped, why we built it, and how to get started." The scheduled slot ran thirty minutes, while the summary itself was billed at twenty.

The billing names three topics. The first was an account of what had shipped in Claude Code. The second was the reasoning behind that work, that is, why Anthropic built it. The third was practical: how someone could get started.

Anthropic recorded the conference, and the keynotes, demos and conversations from San Francisco are available to replay. Dickson Tsai's session is part of that recorded material, and its page on claude.com carries a "Watch recording" option. A developer who was not in San Francisco on May 6, 2026 can therefore still see the talk.